Two managers at an online furniture shop disagree about their Claude API support bot. One wants it faster without spending more per conversation. The other would pay somewhat more for speed, up to an agreed ceiling. The developer testing speed changes worries that naming a single winner will satisfy only one of them.

A measured latency search, which weighs many speed changes on an eval (a scored task set for the workload), selects two results. One is the best at no more than today's cost. The other is the best within the cost limit per task, the ceiling agreed when the plan was set.

The developer picks both after measuring caching, sweeping model, effort and thinking, and trying the remaining changes. Each result is later re-run in a fresh pass, and the managers decide from those numbers.